Marco writes capture software for a conference organizer. One client wants every panelist's camera, another wants whoever is speaking, a third wants only the keynote guest, and Marco wants the app's own feed while testing.

Each request matches one of four selection methods in the Windows raw video capture guide of the partner-built Zoom plugin in Anthropic's knowledge-work-plugins repository. A subscription in the Zoom Windows Meeting SDK targets a user ID, so each method is a way of finding the right ID:

- For all participants, the app loops through `participantList`, the list returned by `GetParticipantsList()`, and subscribes to each.
- For the active speaker, it uses `IMeetingVideoController()->GetActiveVideoUserID()`.
- For its own user, it uses `IMeetingParticipantsController()->GetMySelfUser()->GetUserID()`.
- For a specific name, such as the keynote guest's, it loops through the participants and matches `GetUserName()`.